**If an MCP server says the agent's token lacks a scope, does someone get to approve the extra access? We run self-hosted Claude Managed Agents with workload authorization grants.**

No person approves it. The control is the optional `allowed_step_up_scopes` field, which has no default, on an entry of `agent_identity.wag.authorization_servers` (the list of OAuth authorization servers asked for agents' access tokens). It lists the values beyond the credential's scope that an MCP server can request by returning an `insufficient_scope` error.

The reach is broad. Provided the authorization server allows it, any MCP server under that entry can add the listed values to any agent's token, without anyone's approval. Before listing a value, check that you would accept every MCP server covered by the entry's `urls` prefixes adding it for every agent.